**`gcloud auth application-default login` for the `ant` CLI**

`gcloud auth application-default login` is the sign-in command when the `ant` CLI (latest release, 1.43.0 or later) is used with Claude Models on Google Cloud (Anthropic managed). The CLI's own `ant auth login` doesn't apply to this platform. Besides signing in, `ant` needs the project and the workspace ID, given as environment variables or as the flags `--google-cloud-project` and `--google-cloud-workspace-id`.

```bash
gcloud auth application-default login
export ANTHROPIC_GOOGLE_CLOUD_PROJECT=my-project
export ANTHROPIC_GOOGLE_CLOUD_WORKSPACE_ID=wrkspc_...
```